After a game studio gave each of its four titles a separate workspace, its shared player-support bot began reusing cached prompts less often. The engineers compared prompts byte for byte and found them identical, then spent a day looking for a bug that wasn't in the prompt.

Claude prompt caches are isolated per workspace on the Claude API, Claude Platform on AWS and Microsoft Foundry. When traffic for the same prompt is split across workspaces, each workspace writes and reads its own entries, so the studio now maintains four copies. On Amazon Bedrock and Google Cloud the isolation is per organization instead. On no platform are caches shared across organizations.

How traffic is divided among workspaces is worth checking before blaming a low hit rate on the prompt. Sending the bot's requests through one workspace lets them use the same entry.